# Names and defaults that changed after release 0.15.0 of self-hosted Claude Managed Agents

Self-hosted Claude Managed Agents runs on Kubernetes or Docker Compose, and an operator can upgrade it to 0.20.0 directly from any earlier release. A deployment coming from 0.15.0 or earlier meets several new names and defaults along the way.

The most visible change is a rename: `cma-onprem` is now `cma-server`. Scripts, imports, and alerts that refer to a command or an SDK helper package by name have to be updated.

On Kubernetes, an existing server Deployment can carry either name, and the Helm chart must be told which one. The setting is `earlierNames` in the server values file (`cma-server-values.yaml`), and `helm upgrade` requires it:

```yaml
# The server's Deployment is named cma-onprem
earlierNames: true
```

The value is `false` when the Deployment is named `cma-server`. Whichever applies, the line stays in the file for later upgrades. An operator who sets `true` uses the earlier object names in commands.

One setting has to be removed entirely. If `inference.attribution` or `CMA_INFERENCE__ATTRIBUTION` is still present, the new server doesn't start. In the newer releases, each model call to the Claude API includes session, agent, and environment IDs.

A default also became shorter on Kubernetes. An idle sandbox now ends after about 5 minutes, and the processes inside it end with it. The earlier default was 30 minutes. Where agents leave processes running, setting `sandbox.idleTimeout` to `30m` in every sandbox values file (such as `cma-values.yaml`) restores the old behavior.